**Deciding whether to add Pyvar Arch Compute to Claude**

Three questions help a developer judge whether the Pyvar Arch Compute plugin, offered in the Claude marketplace with an "Add to Claude" option, fits the work at hand.

*Are you contributing to pyvar?* The plugin contains exactly one skill, pyvar-arch-compute, and it is written for people who contribute to the repository at github.com/fibtecltd/pyvar. Its content is architecture notes about that codebase. A developer working on that repository is the stated audience.

*Does your work touch the compute workers?* The skill describes the construction of pyvar's compute workers. Its description names the Numba Monte Carlo kernel, SciPy GARCH fitting and Celery task dispatch among the topics. A contributor about to change the GARCH fitting code, for example, would be working on one of the named subjects. The plugin's summary draws the scope as NumPy/Numba JIT, SciPy, Dask, Ray and Celery+Redis task dispatch, which is a useful list to compare with the libraries in a planned change.

*Has the developer's identity been checked?* The listing shows a developer tier of Verified. The marketplace defines the term this way: "Verified plugins come from developers whose identity Anthropic has verified." The definition concerns the identity of the developer behind the plugin.

A developer browsing by category will find Pyvar Arch Compute filed under both Engineering and Code.